# AI Agents and How Claude Code Works as One

An AI agent is software that can interact with its environment and take actions in order to complete a defined goal. At its core is a large language model operating in a loop in real time. An agent does not have to reach its goal alone, since it can be given access to tools, to external services, or even to other AI agents.

This idea explains the main difference between two Anthropic products. Claude.ai and Claude Code can both help with code, but the key differentiator is that Claude Code works as an AI agent. The terms of the definition map onto it directly. Its environment is a software project, its goal is the task that a developer sets, and its actions are things such as reading code, changing files and running commands.

Working as an agent also helps Claude Code deal with a practical limit called the context window. The context window is Claude's working memory. It can hold a lot of material, but it cannot hold everything at once. Claude Code therefore does not depend on loading an entire codebase into context before it answers. It finds strategic ways to locate the answer within the codebase.

**Review questions**

1. What runs at the core of an AI agent? A large language model that operates in a loop in real time.
2. What can an agent draw on to reach its goal? Tools, external services and other AI agents.
3. What most separates Claude Code from Claude.ai? Claude Code operates as an agent.
4. Why does Claude Code search a codebase strategically? Its context window is large but cannot contain everything at the same time.